**Does prompt caching force me off the tool runner?**

*My research agent fetches long articles through a custom tool. I want those results cached, but the runner builds the tool result for me, so I figured I'd need my own loop.*

You can stay on it. The Claude SDK tool runner (beta) supports result modification: you mutate the tool result before it goes back to Claude. Adding `cache_control` to the result at that point is how you apply prompt caching to it.

The same hook handles transformations of the output, so you could also strip navigation text from an article before Claude reads it. Both changes happen in your code through an SDK helper, while the runner continues executing tools and calling the API.